**Git reads on our Claude Code self-hosted runner started failing after the upgrade to 2.1.353. Is that a known breaking change?**

It may well be. Claude Code 2.1.353 included a breaking change for the self-hosted runner that affects git reads made without workspace trust. It has two parts.

First, these reads now fail on a split index. If your repository uses one, this git command undoes it:

```bash
git update-index --no-split-index
```

Second, git reads without workspace trust refuse to search submodules. Check whether the workspace lacks trust and whether the failing read involves a split index or a submodule search.